An online store gave its agent a home-built refund function. The developer had set the built-in tools to a policy that can pause for sign-off, so she assumed refunds would pause too. In testing, refund calls arrived with no approval step at all.

This is how Claude Managed Agents (beta) treats custom tools, meaning tools you define and run yourself. In the Anthropic C# SDK a custom tool is a `BetaManagedAgentsCustomToolParams`, and it runs without approval unless you set its own `PermissionPolicy`. Her existing setting sits on a different object, the agent toolset `BetaManagedAgentsAgentToolset20260401Params`:

```csharp
DefaultConfig = new() { PermissionPolicy = new BetaManagedAgentsAutoPolicy() },
```

To put refunds behind an approval step, she sets `PermissionPolicy` on the refund tool's own `BetaManagedAgentsCustomToolParams`. Any other custom tool that should need approval gets the same treatment individually, and her event-streaming loop answers the calls that pause.